**`permission_policy` on a custom tool**

`permission_policy` on a Claude Managed Agents custom tool (one the API client runs) is evaluated by the server for every call and defaults to `always_allow`. That default allows the call. `always_ask` asks for a `user.tool_confirmation` first. `auto` judges each call and can allow it, ask or refuse it; a call it cannot judge evaluates to ask, or for some causes to deny, such as an organization out of credits or at a spend limit. The outcome is in `evaluated_permission` on the call's `agent.custom_tool_use` event. Create Agent is beta (`managed-agents-2026-04-01`).

```json
"permission_policy": {"type": "auto"}
```